**Q: We already repeated our Claude baseline several times to gauge eval noise. Can those runs be reused?**

Yes, for two of the three signals in the round-0 diagnostic, the workload check that precedes a model × effort cost search. The transcripts of those baseline repeats, run to set the noise bar, already show output-token share and turns per task, so reading them costs nothing extra. Effort sensitivity is the one signal needing new runs: one or two cheap cells (a cell is one model at one effort setting) on the old model at a different effort. Those runs stay on the model you are migrating away from, and a low-effort one also supplies the token profile used later to project candidate tiers' costs.